**Q: `/create-docker-mcp-tunnel`: does it handle certificates too, and give me something to test against?**

It does both. `/create-docker-mcp-tunnel` is the command in MCP Tunnels, the Claude marketplace plugin that links Claude to a private MCP server by way of an Anthropic MCP tunnel. The command drives a Docker Compose quickstart end to end, and that quickstart covers four things:

- certificates
- proxy config
- cloudflared
- a verifiable sample server

Certificates are the first item on that list, and the sample server is the piece that can be verified. The other two parts, the proxy configuration and cloudflared, belong to the same quickstart, so the one command covers them as well.